**How do I tell when a QuickDesign publish to Meta has finished, and whether any ad failed?**

Watch the job with the QuickDesign CLI, or add `--wait` to `quickdesign meta publish` to get the same tracking inline:

```bash
quickdesign meta publish-status <jobId> --watch --human
```

The job is terminal, meaning no tasks are left to run, when `completed_tasks + failed_tasks === total_tasks`. A terminal job can therefore include failures. Each task moves through these statuses:

```
pending → uploading_media → creating_adset → creating_ad → completed | failed
```

Any task that ends in `failed` carries an `error_message`, which is the field to read when an ad did not get created.